**Enterprise plan, no maps or images in Claude. Broken?**

We moved to Claude Enterprise, and I assumed maps and image search would be on like they were on our Team plan. They aren't.

**Answer:** Nothing is broken, because the two plans have opposite defaults. Team plans have maps and image search results on from the start, while Claude Enterprise plans have them off. To get them, ask someone with the Owner or Primary Owner role in your organization to enable them in Organization settings > Capabilities. Whoever makes that change should know that once the features are active, some data is shared with third-party services, namely Google for maps and weather content and Bing for image results.